### Breaking down usage and cost by Project from PHP

An organization that wants to see usage or cost per claude.ai Project can filter or group Anthropic's usage and cost reports by Project. The Anthropic PHP SDK gained that ability on 2026-12-10, in version 1.20.0. A second dimension arrived in the same release: the reports accepted filtering and grouping by the tags on Projects. Those labels are called Project tags, and 1.20.0 also added support for them in the Admin API.